**Q: Am I right that GDPR and CCPA fall under the `compliance` skill in Anthropic's Legal Productivity Plugin, while redlines and NDA screening belong to other skills?**

Yes, that is the split. The `compliance` skill covers privacy regulations (GDPR and CCPA), review of DPAs (data processing agreements) and data subject requests. Redline generation, meaning proposed edits to contract language, belongs to `contract-review`, which also handles playbook-based contract analysis and deviation classification. The playbook is your organization's set of negotiating positions. Screening of non-disclosure agreements sits in `nda-triage`, which covers NDA screening criteria, classification rules and routing recommendations. These are three of the plugin's six skills.